**Q: Can I force people to put a cost code on their projects? And does an admin have to do the tagging?**

You can require it for new projects. In Claude Enterprise, an Owner sets a project tag's Projects setting to "Required," which makes users set a value for that tag on new projects.

Tagging itself doesn't need an admin. Anyone with "Can edit" access to a project can do it:

1. Open the project.
2. Under Tags, click "Add tag."
3. Select the tag, such as `cost_code`, then pick or enter a value, such as `CC-1042`.

All users in the organization can see tag names and values, so keep sensitive information out of them.